Enterprise Frontier Safeguards (EFS), in beta on Claude Models on Google Cloud (Anthropic managed), belongs in a new organization when a company has both a Business Associate Agreement (BAA) with Anthropic and Legacy Zero Data Retention (ZDR). Such a company should not confirm that its current organization is free of protected health information (PHI). The rule covers both channels for that confirmation: the Verification Portal and the Anthropic account team.